An IT technician, Kwame, has just received credentials for his school district's ticket tracker. He wants to confirm that they work, then look up a colleague by name, and later export a list of everyone.

The Jira Cloud REST API has a call for each step, as listed in the `jira-api` skill of Anthropic's anthropics/claude-tag-plugins repository. `GET /rest/api/3/myself` returns the authenticated user, which makes it a good sanity check. To find the colleague, `GET /rest/api/3/user/search` takes `query`, which matches name or email, and `maxResults`. Once he has her `accountId`, the identifier that Jira Cloud uses for people, `GET /rest/api/3/user` fetches that one user.

The full export uses a similar path with a plural noun: `GET /rest/api/3/users/search` lists all users, paged with `startAt` and `maxResults`.

```
curl -u "email:api_token" -H "Accept: application/json" \
  "${JIRA_BASE}/rest/api/3/myself"
```

Here `${JIRA_BASE}` is the site URL.